An MCP App that loads correctly in Claude on the web and on desktop, yet cannot fetch its scripts, images, or API data on iOS, shows a recognizable pattern. The developer should look at each layer that answers those requests, meaning the server itself, any CDN, and any web application firewall, and ask whether one of them admits traffic only when a certain request header is present. The header to look for is `Referer`, which WebKit on iOS omits from cross-origin subresource requests.